**Q: When the cut-off text goes back in as an assistant message, is it billed as output again?**

It isn't. On the legacy Claude Haiku 4.5, the truncated response you send back as an assistant prefill (a final assistant message that Claude continues) is charged one more time as input tokens. It is not double-charged as output tokens.

The May 8, 2024 Claude Cookbook notebook on sampling past max tokens gives the example of a 4096-token partial response. Those 4096 tokens are output in the first request and are read as input in the second. The original prompt, separately, is charged as input in both requests. Only Claude Haiku 4.5 accepts this prefill; Claude Opus 5.5, Claude Sonnet 5.5, Claude Fable 5.1 and Claude Haiku 5.5 return a 400 for it.